# Questions and answers: the kit lessons in "AI Fluency for pK-12 Train the Trainer"

**Is "pK-12 Train the Trainer Kit" a separate course?**
No. It is the name of the second of two parts within "AI Fluency for pK-12 Train the Trainer", a course offered on Claude Academy at academy.claude.com. The other part is called "Welcome".

**How many of the course's lessons belong to the kit part?**
Three of the four do. "How to use the kit", "Deck and facilitator guide" and "Learner workbook" all sit under "pK-12 Train the Trainer Kit".

**Where is the introduction, if it is not listed under the kit?**
"Introduction: From learner to trainer" is the only lesson in the "Welcome" part.

**Why is "Deck and facilitator guide" labeled lesson 3 when it is second in the kit?**
The label "Lesson 3 of 4" counts from the start of the course. One lesson in "Welcome" and one earlier kit lesson, "How to use the kit", come ahead of it, which puts it in third place overall.

**How long does "Deck and facilitator guide" take?**
Its listed length on Claude Academy is 30 minutes, shown as "30 min" beside the lesson number. That number describes lesson 3 only, not the kit part or the four lessons together.